**Q: We run Claude through Claude Platform on AWS. Do I need a separate Claude API organization just to create user profiles for my end customers?**

No. On Claude Platform on AWS, you create user profiles in the organization you already have on that platform. A user profile represents one of your end customers, and its ID attributes requests to that customer. Make the creation calls against the Claude Platform on AWS base URL and authenticate the way that platform requires. The principal that makes the calls also needs permission: grant it the user profile IAM actions. Amazon Bedrock is a different product with different rules. There, the profiles live in an Anthropic organization on another platform, usually the Claude API.